**Q: We already have a vault for our Claude Managed Agents credentials that wasn't made with Terraform. I figured we'd have to recreate it to manage it as code. True?**

Recreating it isn't necessary. The `anthropic_beta_vault` resource in the Anthropic Terraform provider (`anthropics/anthropic`, public beta) supports import, so an existing vault can be brought under Terraform by its vault ID. That ID is the vault's unique identifier, in the form `vlt_...`. Use the `terraform import` command with the resource address followed by the ID:

```shell
terraform import anthropic_beta_vault.example_beta_vault '<vault_id>'
```

Replace `<vault_id>` with your vault's ID, and replace `example_beta_vault`, which is a sample label, with the name of your own resource block.